**Prepended context**

Prepended context is material added to Claude's context window before Claude sees the user's first token. There is a lot of it, so the user is not the only author filling the window, which has a maximum size. Prepended context can shape Claude's replies; in Cowork, for example, parts of a reply can be traced to it. Its exact contents vary from product to product.